Trust in an MCP server's operator has to come before sending it an agent's signed JWT, because in self-hosted Claude Managed Agents holding that token suffices to act as the agent at its audience until it expires. A gateway should keep the token to itself and use its own credential when calling tools. On the server side, the destinations for tokens are limited by `urls`, set per audience under `agent_identity`:

```yaml
agent_identity:
  issuer: https://agents.example.com
  key_file: /run/cma-server/agent-identity/signing-key.pem
  direct:
    audiences:
      - audience: https://mcp-gateway.example.com
        urls:
          - https://mcp-gateway.example.com
```